Step 1 of `/review-commerce-agent`, a commerce-builder plugin command in anthropics/commerce-agents, is titled "Map the agent". It first settles which code to read. The reference is the current repo when `shopping-agent/core/shopping_agent/backend.py` exists, and otherwise a clone. The agent under review is the path the user gave, or else the code that builds the model request. Claude is told to fill in one line for each row of the agent map, citing the file and line that shows it, to leave any comparison for Step 3, and to present the map in chat before going on.